**`/autocompact [auto|<tokens>]` in Claude Code**

`/autocompact` sets the auto-compact window, which is how full the context window gets before Claude Code compacts automatically. It accepts a size such as `500k`, or `auto` to return to the window tuned for your model. With no argument, it opens a dialog showing the current window. Claude Code saves the value to user settings and applies it to the current session. The command requires v2.1.221 or later.

```
/autocompact 500k
/autocompact auto
```